The maintainer of a real-estate listing writer still runs Claude Opus 4.1, which is deprecated, through Claude Models on Google Cloud (Google managed). To plan the upgrade, she copied a shutdown date from the Claude API schedule into the team calendar.

That date may not apply to her deployment. Google sets the lifecycle dates for the models this offering serves, and those dates can differ from the schedule of the Claude API. The calendar entry should come from Google instead. Google Cloud's "Anthropic Claude models on Agent Platform" page, at https://docs.cloud.google.com/gemini-enterprise-agent-platform/models/partner-models/claude, gives a model's current retirement date.

She looks up Claude Opus 4.1 there, the model her code calls as `claude-opus-4-1@20250805`, and schedules the migration against the date Google shows. For the meaning of the terms Deprecated and Retired, she reads Anthropic's Model deprecations page.